The session tool runner is a Go SDK helper for Claude Managed Agents, created with `client.Beta.Sessions.Events.NewToolRunner`. It handles custom tools, the tools that your own code executes, and it has three jobs: it runs the custom tool calls that are allowed, it sends their results to the session, and it reconnects. Tool confirmations and the display of agent messages are outside what it does.